Chat interfaces, IDEs, code editors and other AI applications exchange data with data and file systems, development tools and productivity tools through a standardized protocol placed between the two groups. The flow is bidirectional between the applications and the protocol, and also between the protocol and the data sources and tools. That intermediate protocol is MCP, short for Model Context Protocol.